**The Claude Platform model-choice guide**

Claude Platform's guide "Choosing the right model" explains how to weigh capabilities, speed, and cost when selecting a Claude model. It is located at https://platform.claude.com/docs/en/about-claude/models/choosing-a-model. These factors vary across the lineup: Claude Opus 5.6 has moderate comparative latency and costs $4 input and $20 output per million tokens, while Claude Sonnet 5.6 is rated fast and costs $2 input and $10 output per million tokens.